**All tabs are closed and Claude asks for the list. Is that an error case?**

No. For `list_tabs` in the Claude API's browser use tool (`browser_toolset_20260801`), return a `browser_state` block whose `tabs` array is empty, and the API gives Claude `No tabs available`. With tabs open, Claude instead receives a heading and one line per tab, indented two spaces, showing the `tab_id`, the title in quotes, and the URL in parentheses:

```text
Available tabs:
  • tab_id tab-1: "Documentation" (https://example.com/docs) (current)
  • tab_id tab-2: "Pricing" (https://example.com/pricing)
```

The `(current)` suffix goes only on the tab you marked `"active": true`. The API writes all of this text from your block.